Anthropic's MCP connector API has one role in relation to third-party servers: it is what a developer uses to connect Claude to them. The servers on the other end are remote MCP servers, deployed by companies to give remote access to services and tools through the MCP protocol. The connector belongs to the Claude API, while the servers are third-party services that come with their own connection instructions.